# Worked example: a greenfield Terraform deploy of Claude apps gateway on Cloud Run

A platform engineer wants Claude apps gateway, which signs in Claude Code users and forwards their requests to Google Cloud's Agent Platform, in a new Google Cloud project. She starts from `terraform/` in `examples/gateway/gcp` of the `anthropics/claude-code` repository. Because it is a working example and not a supported production artifact, she reviews it before applying anything.

**Reading the defaults.** Cloud Run ingress is `internal` and no load balancer gets created, exactly as with the documented `gcloud run deploy` command. One default differs from that command: the assets grant `run.invoker` to `allUsers` instead of using `--no-invoker-iam-check`.

**Stage one.** She runs a targeted apply that creates the Artifact Registry repo for the gateway image.

**Stage two.** She builds the image and pushes it. Her laptop is not an amd64 host, so she builds with `--platform=linux/amd64 --provenance=false`. An image from a non-amd64 host would fail at deploy with `Container manifest type … must support amd64/linux`. The same message appears when buildx emits an OCI image index, and the same pair of flags resolves it.

**Stage three.** With the image in the registry, a full apply creates the rest of the deployment.

**After the apply.** The gateway is running, and she arranges a privately resolvable hostname for it, which Cloud Run does not provision. Developers still can't use it from Claude Code's `/login`, because their machines lack the gateway URL. She pushes the full managed settings snippet to each device via MDM, including `forceLoginMethod`, `forceLoginGatewayUrl`, and the `parentSettingsBehavior: "merge"` opt-in.